Getting an AI agent to deliver varied, well-designed results on its first attempt required more than a model swap at one startup. For the agent to make visual decisions on its own, the team reworked the core creation experience around a data model native to large language models. It also aligned with coding principles and frameworks such as Tailwind, described in Anthropic's case study as ones Claude performs well on. The company is Mutiny, which uses Claude Opus to generate branded sales assets.